n8n's AI Workflow Builder replaced a two-tab habit common among n8n users. Before it existed, many kept n8n open on one side and a chat-based LLM on the other, copied a suggested workflow across, pasted it in, hit an error and repeated. The external model had no context about what was happening inside the tool. The Claude-powered builder holds that conversation inside n8n with context about the user's workflow, which the Claude customer case study says makes errors more diagnosable and suggestions more relevant.